Feature completion and development velocity are strongly indicated by the number of pull requests created during Claude sessions, in the assessment of the Claude Code ROI guide. Among the guide's three core productivity metrics, this one alone is rated high reliability; commit count is rated medium and lines of code low. Claude Code telemetry reports the figure under the name `claude_code.pull_request.count`.